**Why plugin validation complains about `bin/`**

*Q: My Claude Code plugin has a few files in its `bin/` folder and validation now warns about them. It never used to. Why, and will it break my strict check?*

The warning exists because claude.ai refuses a plugin that has files in its `bin/` folder. Claude Code 2.1.336 (December 3, 2026) added it to `claude plugin validate`, so you can learn about the problem at validation time. The result depends on the flag:

- `claude plugin validate` gives a warning for such a plugin.
- With `--strict`, validation fails on it.

So a check that uses `--strict` does fail for your plugin as of that release. If the plugin is meant for claude.ai, treat the warning as a real problem.